Zip is the underlying format of a packaged Claude skill, though the file carries the extension .skill. A package called `my-skill.skill`, for instance, is a zip file holding every file of that skill with its directory structure maintained. Such files are built by running:

```bash
scripts/package_skill.py <path/to/skill-folder>
```

This `package_skill.py` script is the one described by skill-creator, the skill-writing guide in the financial-analysis vertical plugin of Anthropic's GitHub repository anthropics/financial-services.